Every signed agent token that reaches a parking-garage reservation API is refused with "unknown issuer." The developer had compared the token's `iss` claim with her own authorization server's URL, reasoning that there was only one issuer to think about.

Workload authorization grants in Claude Managed Agents (beta, by request) are JWTs that Anthropic sends to a token endpoint in exchange for an access token, and accepting them involves two issuer URLs:

* **The customer issuer** is an Anthropic URL that identifies a customer, meaning the organization that runs the agents. It starts with `https://identity.anthropic.com/issuers/`.
* **Your server's issuer** is the URL that identifies the garage company's own authorization server, for example `https://auth.example.com`.

The fix is to compare `iss` with the stored customer issuers and to compare `aud` with her own server's issuer.